**Q: No SDK, only a terminal. How do I kick off a run of a Claude Managed Agents agent?**

Create a session with the `ant` CLI. The agent and the environment must both exist already, since the command takes their IDs:

```bash
ant beta:sessions create \
  --agent agent_011CYm1BLqPXpQRk5khsSXrs \
  --environment-id env_01595EKxaaTTGwwY3kyXdtbs \
  --title "Summarization task"
```

Watch the flag names: the agent goes in `--agent`, while the environment goes in `--environment-id`. If you created both with `ant apply`, their IDs are in `claude-lock.json`. The command returns JSON that includes, among other fields, the new session's `id` and its `status`:

```json
{
  "id": "session_01JZCh78XvmxJjiXVy3oSi7K",
  "status": "running"
  /* ... */
}
```

Save that `id`, because the commands that send messages to the session and list its events need it.